Long Session, a Claude marketplace plugin, includes three hooks, each of which runs at a particular point in a session. PostToolUse runs after a tool call. SessionStart runs when a session starts. UserPromptSubmit runs when a prompt is submitted. The plugin's listing shows these three alongside its two other included items, "budget" and "handoff".